Dana runs a small architecture practice and wants supplier information gathered from the web. She has two worries. She doesn't want to write step-by-step instructions, and she doesn't want software grabbing her screen or making choices she can't see.

Claude Cowork, Anthropic's product for delegating tasks to Claude, addresses both. Dana states what she needs and leaves the method to Claude. For web tasks, Claude opens browsers, and it takes over her screen only when it has to. While it works, it displays each step: the files it opens, the tools it uses and the choices it makes. Dana can follow that record from anywhere, and if Claude heads in a direction she doesn't want, she can redirect it.